**Months of prompt tuning for a car-repair advisor**

The developer of a car-repair advice app has refined standing instructions that tell Claude to ask for make and mileage before diagnosing anything. She sends them, along with the model name `claude-opus-5-6`, in each Messages API call, and worries that migrating means reworking them into a new format.

Claude Managed Agents (beta, header `managed-agents-2026-04-01`) uses the same fields for the system prompt and the model. What changes is their location: they are set on the agent definition. In Python she passes them to `client.beta.agents.create()`, where the instructions are a single `system` string and the model ID goes in `model`. Sessions then reference that agent by `id` and `version`, and the `user.message` events she sends carry only the driver's question. On Amazon Bedrock, parts of the standard migration guidance don't apply as written.